**Output schema (MCP tools, TypeScript SDK)**

An output schema is the part of a Model Context Protocol (MCP) tool definition that tells clients what shape of data to expect from the tool. The example weather server, built on the TypeScript MCP SDK 2.0.0 or higher, writes its output schemas with zod, using `z.object({...})`. Every `.describe()` call attached to a field explains that field to whoever reads the schema.

```typescript
import * as z from "zod/v4";

const alertsOutputSchema = z.object({
  alerts: z
    .array(
      z.object({
        event: z.string().describe("The kind of weather event"),
      }),
    )
    .describe("Active alerts, empty if there are none"),
});
```

This excerpt shows one of the five alert fields.